"Let's just try five rounds and see what sticks," suggests a developer tuning a Claude-powered book-blurb writer for a public library. The eval has 20 cases, each run once and graded pass or fail, and its baseline noise is larger than the gain the team hopes for.

Those rounds would be wasted, because the improvement could not be told apart from noise. In the `/claude-api hillclimb` workflow, which repeatedly edits an app and re-scores it on a fixed eval, this problem is diagnosed from the baseline and raised before the loop starts. When the noise floor is too large to reveal the target improvement, three remedies are on offer:

- More reps: run each case several times.
- More cases: grow the eval beyond 20 blurbs.
- A finer-grained metric: grade on something more detailed than pass or fail.

The team settles this first and only then begins round 1.